An MCP server can suggest a starting value for any field it asks a user to fill in through form mode elicitation, whatever the field's type. Pre-filling is recommended (SHOULD) and applies only to clients that support the feature, under the 2026-07-28 Model Context Protocol specification. The server expresses the suggested value in the `requestedSchema` property through the optional `default` keyword, which here proposes "Red":

```json
{
  "type": "string",
  "title": "Color Selection",
  "enum": ["Red", "Green", "Blue"],
  "default": "Red"
}
```